A volunteer has contributed three helpers to the open-source Claude Code plugin that Thabo maintains. Each is described as "helps with code," all are blue, all can use every tool, and none has been tried out. He needs grounds for his review comments.

The agent-development skill in the plugin-dev toolkit warns against each of these: generic descriptions without trigger scenarios, giving all agents the same color, granting unnecessary tool access and skipping testing.

Its recommendations supply the fixes. Name 2-4 trigger scenarios as prose in the `description`, the field that defines when Claude should trigger the agent. Put detailed worked scenarios as prose bullets in a "When to invoke" section of the body. Use `inherit` for `model`, meaning the parent's model, unless there is a specific need. Choose tools by least privilege, the minimum needed. For the read-only analyzer, Thabo suggests:

```yaml
tools: ["Read", "Grep", "Glob"]
```